**Q: If I close the matter I'm currently working in with the ip-legal plugin, I assume it also stops being the active one. Correct?**

Correct. In the ip-legal plugin from Anthropic's claude-for-legal repository, closing is handled by the matter-workspace skill:

```
/ip-legal:matter-workspace close zenith-dmca
```

The command checks that `matters/<slug>/` exists, appends a "Closed" entry with today's date to that matter's `history.md`, and moves the folder to `matters/_archived/<slug>/`. When the matter being closed was the active one, it also changes the `Active matter:` line in the practice-level CLAUDE.md (the plugin's practice profile) to `none — practice-level context only`. That reset is conditional on the closed matter having been active. The folder is archived and never deleted.